**Pointing MDM-managed devices at a Claude Desktop configuration endpoint**

An organization that manages devices with MDM (mobile device management) can still have Claude Desktop fetch per-user settings from a self-hosted endpoint, known as a bootstrap server. The devices only need to learn where that server is, and an MDM profile carries that information. The address of the endpoint goes in the `bootstrapUrl` key. When a separate identity provider is in use, the same profile adds a second key, `bootstrapOidc`.